Amazon Bedrock does not support `web_search` or `web_fetch` for a Claude Managed Agents agent: the result of naming one of them in a `configs` entry is a 400 error. Apart from that restriction, an agent can be given as many as 256 tool configurations, such as the `agent_toolset_20260401` entry shown here. In the Anthropic Terraform provider they are declared in `tools` on the `anthropic_beta_bedrock_agent` resource.

```terraform
tools = [{ agent_toolset_20260401 = {} }]
```